# Worked Example: One MCP Request, from Token to Response

This walkthrough traces progress reporting for a single request under the Model Context Protocol (MCP), specification version 2026-07-28.

The client begins. It calls `some_method` and asks for updates by supplying a progress token, the identifier `"abc123"`:

```json
{"jsonrpc": "2.0", "id": 1, "method": "some_method", "params": {"_meta": {"progressToken": "abc123"}}}
```

That message is trimmed to show only the token. It omits the `_meta` request metadata (`io.modelcontextprotocol/protocolVersion`, `io.modelcontextprotocol/clientInfo` and `io.modelcontextprotocol/clientCapabilities`), and a real request MUST include the required `_meta` fields.

Partway through the work, the server reports that it has reached 50 out of 100:

```json
{
  "jsonrpc": "2.0",
  "method": "notifications/progress",
  "params": {
    "progressToken": "abc123",
    "progress": 50,
    "total": 100,
    "message": "Reticulating splines..."
  }
}
```

Compare where the token appears in the two messages. The request nests it under `params._meta`, while the notification places `progressToken` directly in `params`, next to `progress`, `total` and `message`.

Whole numbers are not the only choice. Both `progress` and `total` MAY be floating point, so a server that thinks in fractions could send three notifications reporting 0.2, then 0.6, then 1.0 against a `total` of 1.0.

The last step belongs to the server. Once the operation is complete it sends the method response. The full order is request with token, then progress notifications, then response. Progress notifications MUST stop after completion, so nothing further is reported for this operation under `"abc123"`.